**Making Linux Node come first for Claude Code on WSL**

Windows PATH entries carry over into WSL and can override the Node that nvm manages. A person running Claude Code there may find that `claude` picks the Windows copy of Node when the Linux copy was intended. Placing the Linux node directory at the front of PATH fixes the order. The file to edit is `~/.bashrc`, and the line it needs is:

```bash
export PATH="$HOME/.nvm/versions/node/$(nvm current)/bin:$PATH"
```